**Q: I'm used to assembling API requests as JSON by hand. In the Anthropic SDK for Java, how do I put together the prompt, the model and the token limit for a call to Claude?**

You use a builder, an object on which you chain one method call per setting. Start from `MessageCreateParams.builder()` and finish with `.build()`:

```java
MessageCreateParams params = MessageCreateParams.builder()
    .maxTokens(1024L)
    .addUserMessage("Hello, Claude")
    .model(Model.CLAUDE_OPUS_5_6)
    .build();
```

Here `.maxTokens(1024L)` sets the maximum tokens to 1024, written as a Java `long`. The `.addUserMessage(...)` call adds your prompt as a user message, and `.model(...)` picks the model. The result is a `MessageCreateParams` object that holds the request's parameters. Both `MessageCreateParams` and `Model` are imported from `com.anthropic.models.messages`.